The code review instructions in REVIEW.md of anthropics/anthropic-sdk-ruby include a rule about values that the Anthropic SDK for Ruby doesn't recognize. Reviewers report as Important, in the file's words, "Code that fails on an enum member, union variant or field this version does not know". The rule names three kinds of unknown value: enum members, union variants and fields.